Prompts at a grant-writing service were polished over many months against an earlier Claude model. After the switch to Claude Fable 5.2 (`claude-fable-5-2`), drafts read differently from what the staff expect, and a developer has begun changing instructions by trial and error, one sentence at a time.

Guesswork isn't the only option. Claude Fable 5.2 has behavioral differences and prompting patterns that are specific to it, and Anthropic collects them in a guide titled "Prompting Claude Fable 5.2," part of the prompt engineering material on Claude Platform: https://platform.claude.com/docs/en/build-with-claude/prompt-engineering/prompting-claude-fable-5-2. The developer can read how this model version differs, compare those points with the existing prompts, and revise using the patterns described there. A separate resource, the migration guide, covers what changes when moving from Claude Fable 5.1 or from a Claude Opus model.